Mei's wedding-planning bot sometimes checks the weather before advising clients, and she wants to read why it made each lookup.

Adaptive thinking with tools on Claude Sonnet 5.5 covers this. In adaptive mode the model may think before its first tool request and again between tool calls, with no beta header. In the Anthropic Python SDK, with her tool definitions in `tools`:

```python
response = client.messages.create(
    model="claude-sonnet-5-5",
    max_tokens=16000,
    thinking={"type": "adaptive", "display": "summarized"},
    output_config={"effort": "xhigh"},
    tools=tools,
    messages=[{"role": "user", "content": "Should Saturday's ceremony move indoors?"}],
)
```

On Claude Sonnet 5.5, `display` defaults to `"omitted"`, which returns thinking blocks with empty text, while `"summarized"` returns a summary of the reasoning. Effort can be `low`, `medium`, `high` (the default), `xhigh` or `max`, and at lower effort the model may skip thinking entirely on easy requests. Thinking tokens count toward `max_tokens`, so 16000 leaves headroom.